After reading about a Claude capability that would suit a fitness-class transcription app, its developer wonders whether it works through the company's Google Cloud project. A friend says "it works on Google Cloud," which leaves the question open, because Google Cloud has two Claude offerings and each documents its feature support separately.

The offerings are Claude Models on Google Cloud (Anthropic managed), where Anthropic operates the Claude API, and Claude Models on Google Cloud (Google managed), where Google operates Claude models as part of Agent Platform.

For a single feature, the developer finds its page through the Features overview and reads the **Availability** section, which names each offering that supports the feature. The name to look for is the offering that the app actually uses. For a wider view, each offering's own page has a section on feature support.